Picture an admin screen that should show only the Skills a team uploaded for Claude, leaving out Anthropic's pre-built ones such as `xlsx` and `pdf`. The filtering can be part of the API call: a parameter named `source` narrows the listing by origin. That parameter belongs to the List Skills endpoint, which returns Agent Skills of both kinds, Anthropic and custom.